**Q: My notes say the Files and Skills APIs are still pre-release. I use Anthropic's TypeScript SDK for Bedrock. Are my notes stale?**

They are out of date. The release notes for version 0.33.0 of Anthropic's TypeScript Bedrock SDK (`@anthropic-ai/bedrock-sdk`), dated 2026-08-19, recorded that the Files and Skills APIs had become GA, meaning generally available. That release also added two toolsets, one for computer use and one for browser use. When you update your notes, attach both changes to the same entry: version 0.33.0 on 2026-08-19 covered the general availability of the Files and Skills APIs and the new computer use and browser use toolsets.